Two automated jobs at an accounting software firm need identities: one runs tests, and the other handles administrative work for the organization. The DevOps engineer wonders how to give them different standing. The Claude API's beta Create Service Account endpoint, `POST /v1/organizations/service_accounts`, has an optional body parameter for this, `organization_role`. It sets the service account's org-level role and accepts `"admin"` or `"developer"`. When it is left out, the role is `developer`.

The test job needs only a name:

```json
{"name": "test-runner"}
```

The administrative job states its role:

```json
{"name": "org-automation", "organization_role": "admin"}
```

Both calls require an `org:admin`-scoped OAuth access token, not an Admin API key. Creating the `admin` one may also require an interactive credential, meaning a user OAuth token or a Console session.